**Q: Is `allow_mcp_servers: true` mandatory for MCP in a `limited` Claude Managed Agents environment? I'd prefer to name hosts one by one.**

It isn't mandatory. Under `limited` networking there are two ways to let an agent reach the MCP servers it declares: set `allow_mcp_servers: true`, or put the servers' domains in the environment's `allowed_hosts` list. Either one is enough.

With the host-by-host route, the list must cover every declared MCP server. Suppose the agent declares GitHub, Linear and Slack servers and you list only two of the domains. Session creation then fails with a 400 naming the blocked hosts. Whenever you add an MCP server to the agent later, add its domain to `allowed_hosts` too.